To show a user that a dynamic workflow run now exists in a Claude Managed Agents (beta) session, a client needs the run's identifier, name, description and declared phases. These arrive together on `workflow_run.created`, as `workflow_run_id` (prefixed `wrun_`), `name`, `description` and `phases`. The name comes either from the model or from the server. The description can be `null`, which happens when the workflow gives none. The run's state is reported by the status event that follows.